`platforms` is the exception to enum casing in a TRES Finance ledger URL: its values are lowercased, so `ethereum` is right and `ETHEREUM` is wrong. Other enum IDs must match the schema exactly, giving `SPAM` rather than `Spam` and `CRYPTO` rather than `crypto`. The tres-ledger-link skill, from the TRES Finance plugin for Claude Code, also forbids putting display names where the dashboard expects enum IDs.

```
?platforms=ethereum&activities=SPAM&showSpam=true
```